Nutrient DWS, the local Claude Desktop extension for document processing with Nutrient, uses OAuth, an authorization protocol, for the Nutrient API. Its Claude marketplace listing says that the extension "opens a browser for OAuth on the first request that uses the Nutrient API." The trigger for the browser step is specific: it is the first request that actually uses the Nutrient API.